SEP-1024, created on 2025-07-22, introduces new requirements for Model Context Protocol (MCP) client implementations, namely consent before local server installation commands run. It leaves the core MCP protocol and the wire format as they were. Existing MCP servers therefore remain unchanged, an impact the proposal rates as low. No protocol-level backward compatibility issues exist, because SEP-1024 addresses how clients behave rather than the MCP wire protocol.